An operations engineer, Fatima, is wiring up an assistant for her team's pull requests. She has three credentials in front of her and can't tell which one is used to talk to GitHub and which ones reach the model.

Claude Code Action (repository anthropics/claude-code-action) keeps the two purposes apart. For GitHub authentication there is an order of priority: a user-provided `github_token` input comes first, and the GitHub App OIDC token is the default. If Fatima supplies `github_token`, it takes priority over the App token. If she leaves it out, the default applies.

The other two inputs, `claude_code_oauth_token` and `anthropic_api_key`, are for the Claude API, not for GitHub. Neither has a place in the GitHub priority order. To read how the GitHub token gets set up, Fatima can open `src/github/token.ts`, where token setup lives.